Is it worth asking Claude Sonnet 5.5 for the answer first and for the JSON afterward? In testing on tasks that take a few reasoning steps, doing so scored well on both measures that matter, namely whether the answer was right and whether the output complied with the JSON format. The drawback was spending and waiting: cost and latency both came out very high. This pattern, one Claude API request for the answer and another for the JSON, is what splitting the request in two refers to.